Technicians at an elevator-repair company photograph wiring schematics and ask an app built on Claude Sonnet 5.5 about them. The developer added a way for the model to magnify parts of the picture, yet accuracy didn't move. The app runs at `medium` effort to keep replies quick.

The effort level explains it. Effort is the main control for how much Claude Sonnet 5.5 thinks. On technical drawings, tools that crop, zoom or run code on the image help only from `high` effort upward, and the benefit is greatest at `xhigh` and `max`. At `low` or `medium`, the magnifier doesn't pay off on this kind of input.

The developer should keep the tool and raise effort to at least `high` for schematic questions, accepting a longer wait before the reply starts. Charts behave differently: there the same tools help at every effort level.